**Q: OpenLens plugs into Claude, so I assume it only reports how my brand shows up in Claude's own answers. Right?**

No, its coverage is wider than that. Claude is the assistant that OpenLens connects to, and it is also one of seven platforms that the OpenLens marketplace listing names. Connecting OpenLens to Claude lets a user check a brand's visibility across ChatGPT, Perplexity, Google AI, Gemini, Grok, Claude, and DeepSeek. Visibility here refers to how the brand appears in the AI-generated answers on those platforms. The listing names Google AI and Gemini as two separate entries.